**Is it true that, for the Small Business plugin's voice profile, the phrases I never use matter more than the ones I do?**

Yes. Of all the traits it captures, the `voice-profile.md` file in Anthropic's Small Business plugin says the never-dos matter most. Never-dos are words and structures that are absent from every sample of the owner's writing. The reasoning is about detection: when an owner has never once written "circle back," "reach out to see if," or "hope this finds you well," any of those phrases in a message is an instant tell that someone else wrote it. The profile records such phrases in a list labeled "Never uses".